The announcement generator for a harbour ferry line was given everything it needs to stop using a long-lived secret: a rule ID, an organization ID and an identity token file. Even so, it keeps calling the Claude API with the secret it has always had, which a shared deployment template still injects.

The new settings belong to Workload Identity Federation (WIF), in which the Anthropic SDK trades an identity provider's JWT for a short-lived Anthropic token. The federation variables rank fourth in the SDK's credential precedence, while `ANTHROPIC_API_KEY` and `ANTHROPIC_AUTH_TOKEN` rank second. With either of those two set, federation is overridden entirely.

A migration from API keys to WIF therefore includes removing both variables from the template or the startup script:

```bash
unset ANTHROPIC_API_KEY
unset ANTHROPIC_AUTH_TOKEN
```

Removing them matters, because a variable left as an empty string can still hold its place in the order.